**How does the breakdown-diagnosis skill use past repair records, and what happens if the machine is brand new?**

In Anthropic's Claude for Manufacturing plugin, maintenance history means what has broken before, what fixed it, and what was replaced recently. The breakdown-diagnosis skill weights recency and symptom similarity together for these records. A part replaced last week bears on this week's failure in a way a five-year-old record does not, both because it may be the cause and because it may have been installed wrong. For a new asset with no history, the skill falls back to the manufacturer's manual and to sibling assets of the same model, and Claude is told to state which of them it used.